One live connector is enough to trigger the prove-value recipe during onboarding in Anthropic's Small Business plugin; the second connection is not a precondition. When a session opens with connectors already active, the recipe that matches the owner's primary headache comes first and the interview follows it. This timing is laid down under recipe selection in the checklist of the `smb-onboard` skill.